Preserving what Claude Sonnet 5.5 jotted down during a tool-calling turn depends on how the assistant turn is replayed. With `thinking: {"type": "between_tools"}`, notes between tool calls that exceed a sentence or two reach your application in summarized form, yet sending them back exactly as received restores the complete wording for the model. Pass along the whole assistant turn without edits, including the items that carry those summaries: the `thinking` blocks.